**I run an online shop. Can the business-pulse skill in Anthropic's small-business plugin show my store activity, or is it only for accounting and CRM data?**

It can show your store activity if your shop runs on Shopify. The business-pulse skill, part of the small-business plugin in Anthropic's GitHub repository anthropics/knowledge-work-plugins, produces a one-page snapshot of a business from its connected tools, and Shopify is one of the data sources it can draw on. From Shopify it pulls three things: orders, revenue and fulfillment status. The stated purpose is that a commerce business sees its actual day in the pulse. The mapping for Shopify lives in the skill's `reference/v2_sources.md` file.